**`requires_action` is a signal you may beat**

`requires_action` appears as `stop_reason.type` on `session.status_idle` when a Claude Managed Agents (beta) session has nothing left to do and a tool call is still unanswered. The waiting calls are listed in `stop_reason.event_ids`. A client need not hold off until then, because the result for an allowed custom tool call can be sent the moment `agent.custom_tool_use` arrives. In a session without async tools, the idle event for that call is emitted anyway and can be ignored.